**Keeping a Claude Code conversation from being summarized while you're away**

If you use Claude Code through the desktop app or in VS Code and don't want idle conversations compacted into summaries, edit the settings where the session actually runs. That means `~/.claude/settings.json` on that machine, or inside that WSL distribution for a WSL session; a different Claude Code settings file is also accepted. The entry to add is `"idleCompaction": false`. Versions earlier than v2.1.290 ignore that key, and on those you stop idle compaction by turning off `autoCompactEnabled`.

```json
{ "idleCompaction": false }
```